# Troubleshooting a Claude Agent SDK agent on Modal

These entries cover the Modal tier of the Claude Cookbook recipe "Hosting your agent", which runs a Python Claude Agent SDK agent in a `modal.Sandbox`.

**`modal setup` won't run in a notebook cell.** The command opens a browser, so it needs a terminal. Run `pip install modal` and then `modal setup` there, once.

**The `anthropic` secret is missing.** Modal injects `ANTHROPIC_API_KEY` from a secret with that name. Create it:

```bash
modal secret create anthropic ANTHROPIC_API_KEY="$(grep ANTHROPIC_API_KEY hosting/.env | cut -d= -f2)"
```

**A request that worked on Docker needs a token on Modal.** The container's HTTP server, `server.py`, enforces a bearer token only when the environment variable `AGENT_AUTH_TOKEN` is set. The Modal deploy sets it, and the Docker and Kubernetes tiers are unaffected. Take the URL and token that `python hosting/modal/modal_app.py` printed alongside the sandbox ID, and include the header:

```bash
curl -N -s -X POST "$MODAL_URL/sessions/demo-1/messages" \
-H "Authorization: Bearer $MODAL_TOKEN" \
-H 'Content-Type: application/json' \
-d '{"prompt":"What are the latest AI agent trends?"}'
```

**It's unclear whether the response has finished.** The reply is a stream. Each `event: message` carries an SDK message, and the stream is complete at `event: done`.

**Session storage misbehaves with many sandboxes.** Sessions are the conversations that the SDK saves to disk. On Modal they live in a `modal.Volume` mounted at `/data`, through the `CLAUDE_CONFIG_DIR` trick that the Docker tier also uses. Many concurrent writers can run into the Volume's commit semantics. If that happens, replace it with a SessionStore, which mirrors transcripts to shared storage and is what the Kubernetes tier and production deployments rely on.